Reviewing a pull request involves analyzing the proposed changes, putting them in context, commenting inline and helping fellow reviewers understand what was modified. Factory automates these steps with a Claude-powered system that belongs to its family of Droids, the company's AI systems for software development. Anthropic's case study on Factory names this product the Review Droid.